# Pairing session: shutting off a host from Python

*Two engineers work with the Claude Tag API, a beta for Claude Enterprise organizations only. They want to turn a domain entry, one of a Bundle's allow or block rules, from allow to block.*

**Priya:** My update contained only `action`, and I got a bare `400`. There's no error code in it.

**Tomás:** A missing code narrows things down. It can mean a `match` list outside 1–100 items, a path pattern outside 1–1,024 bytes, or an `action` switch without `ports`, `methods`, and `path_patterns`. You sent no lists, so it's the switch.

**Priya:** I thought updates were partial.

**Tomás:** Normally they are. You can send `match` or `action` or the pair, and anything left out keeps its stored value, even inside `match`. Going between allow and block is the exception, and those three fields become mandatory.

**Priya:** I don't want to restrict the block, though. Every request to those hosts should be refused.

**Tomás:** Pass `None` for each one. That satisfies the requirement.

```python
domain = anthropic.Anthropic().beta.organization.claude_tag.bundles.domains.update(
    "apr_01Tk7mWb4XcQ9dF2yLs8Vn3e",
    bundle_id="capp_011CZkZjLP1cWxj5EtMmdgbq",
    match={"ports": None, "methods": None, "path_patterns": None},
    action={"type": "block"},
)
```

**Priya:** The tooling team will rewrite this in Ruby. Do the names carry over?

**Tomás:** Not all of them. In Ruby, `methods` is `http_methods`. Rust uses `request_match` for `match`, while Java and PHP use `pathPatterns`. For C# or Go, they'd write `Match`, `Action`, `Ports`, `Methods`, and `PathPatterns`.